To keep version pinning intact on a Claude Code self-hosted runner (the process that executes cloud sessions on your infrastructure, a public beta for Team and Enterprise plans), custom launch code has to hand control to the runner's own binary and never to a PATH-resolved `claude`. That binary's path is in `$CLAUDE_RUNNER_CLAUDE_BIN`, and the script should `exec` into it. One place for such code is a script that replaces the built-in child spawn once checkout is done, on each session start and each resume, with the environment variables a wrapper script would receive. That script is the `command` lifecycle hook.